**Where is the time saving supposed to come from with Paycor WISE Assistant in Claude?**

The Claude marketplace listing for the Paycor WISE Assistant plugin attributes it to reduced context switching, meaning less moving back and forth between applications. Workforce information and Paycor process guidance are accessible directly in Claude, so the user can stay in one place. The listing also claims that answers and insights arrive faster: users can ask questions in plain language, retrieve authorized information, and summarize workforce trends or reporting insights. Retrieval is described as covering authorized information specifically. These benefits are the listing's own claims about the plugin.